An IT administrator at a hospitality group, Rafael, is rolling out Model Context Protocol (MCP) servers to several subsidiaries. Staff should sign in with their existing company login, each subsidiary should stay separate, and administrators should approve access once. Every step produces friction with the identity provider (IdP).

Enterprise identity integration is in scope for the MCP Authorization Interest Group. The group discusses requirements and friction points in connecting MCP servers to enterprise IdPs such as Okta, Entra ID, Ping, and Keycloak, including SSO (single sign-on), tenant isolation, and admin consent flows. It particularly seeks operators who integrate MCP with enterprise IdPs. Rafael can describe his requirements in a thread in `#auth-ig` on the MCP Contributors Discord. He should expect a discussion of patterns, because step-by-step setup for an individual IdP product is out of scope.